**`version.json` and plugin updates**

`version.json` is a file in the folder of a plugin deployed through `org-plugins/`, the system-wide directory that Claude Desktop on 3P loads organization plugins from. It holds the `version` string that triggers updates. To roll out a new release, an administrator updates the plugin's files and changes that string. Users receive the new version the next time they launch Claude Desktop.

```json
{"version": "1.2.3"}
```